**Q: I figured I'd set the extension policies to "false" on every laptop and let the in-app allowlist decide which Claude Desktop extensions get through. Is that right?**

No, that setup works against the allowlist. For Team and Enterprise plans, Claude Desktop's enterprise policy controls at the user-machine level override the in-app allowlist. Two Boolean policy keys matter here: `isDesktopExtensionEnabled`, which enables or disables extensions, and `isDesktopExtensionDirectoryEnabled`, which enables access to the extension directory. If you want to use the allowlist, make sure neither key is set to "false", so that the allowlist can populate the available registry. Both keys default to true, so leaving them alone satisfies the requirement. On Windows, a DWord value of 1 sets either key to true explicitly.